The ap-processor skill in Anthropic's small-business plugin sets a format for reporting an exception, meaning a problem found when matching a vendor bill. Claude is to give the vendor, the invoice number, both numbers being compared, and the dollar impact. The stated reason is that vague exceptions get ignored. Its sample wording for a price above the purchase order (PO) reads: "Ferguson inv 88231, line 2: billed USD 1,240 per unit, PO says USD 1,160. Two units. USD 160 over."